Tracking a site's rankings, clicks and indexing from inside Claude is the job of a marketplace plugin that Markifact makes. Someone browsing the Claude marketplace would find it listed in the Marketing, APIs and Websites categories. The plugin's full name is Google Search Console by Markifact, and its listing opens with the line "Track rankings, clicks and indexing in Claude."